# Worked example: removing Anthropic's access to an EFS bucket with Terraform

Priya's organization used an Amazon S3 bucket as customer-owned storage for Enterprise Frontier Safeguards (EFS), which is in beta. She has taken the bucket off every workspace, and the delete of its storage destination has finished. The remaining job is to end Anthropic's access without losing the stored data.

**Choosing the tool.** Anthropic reaches the bucket through IAM roles, so removing access means removing those roles with the tool that made them. That could be CloudFormation, Terraform, or a team's own tooling, in which case the team deletes the roles itself. Priya's roles came from Terraform.

**Running the removal.** She wants only the roles and their policies removed. She opens the folder that holds the bucket's Terraform file, copies the removal command from the file's header, and runs it with the same region and values that she used at setup.

**Reading the plan.** Terraform warns about `-target`, which is expected. Priya reads the planned resources one by one and confirms that each is an `aws_iam_role` or an `aws_iam_role_policy`. Then she types `yes`.

**What is still in the bucket.** The Sealed Safety Data remains until she deletes it. Transcripts and Safety Cases remain until the bucket's lifecycle rules expire them.

**What she records for the team.** A later apply recreates the roles. Nobody should select this bucket for a workspace until the roles exist again. Her note adds that with fixed role names, or on Claude Platform on AWS, Anthropic doesn't check a **Draining** bucket (one that no workspace uses any longer) before a save. Such a save can succeed while writes to the bucket are impossible.